Noor's logistics team has been pleased with letting Anthropic run web search and Python execution for their shipment-research app, since there is no crawler or sandbox to look after. She now wonders whether the same arrangement exists for more than a single capability, because her team would rather not operate the agent itself either.

Managed agents on Claude Platform are the feature to look at. Server tools, such as web search, code execution and web fetch, are declared by the developer in the `tools` array and run on Anthropic's infrastructure, one tool at a time. Managed agents take that "hosted by Anthropic" idea and extend it to the entire agent. Server tools suit Noor when she wants one hosted capability in a `messages.create` call, and managed agents suit her when the whole agent should be hosted.